**`TextBlockParam` plays two roles beside `SearchResultBlockParam`**

`TextBlockParam`, from `anthropic.types` in the Anthropic Python SDK, builds a text block. In a search results request to the Claude Messages API it appears twice: nested in a result's `content` list, where it holds the citable passage, and at the message level, where it holds the user's question. `SearchResultBlockParam`, imported from the same module, builds the surrounding `search_result` block.

```python
from anthropic.types import TextBlockParam, SearchResultBlockParam

client = Anthropic()

response = client.messages.create(
    model="claude-opus-5-6",
    max_tokens=1024,
    messages=[{
        "role": "user",
        "content": [
            SearchResultBlockParam(
                type="search_result",
                source="kb://library-loans",
                title="Loan Periods",
                content=[TextBlockParam(type="text", text="Books may be borrowed for three weeks.")],
                citations={"enabled": True},
            ),
            TextBlockParam(type="text", text="How long can I keep a book?"),
        ],
    }],
)
```